`<config_dir>/credentials/<profile>.json` is the sandbox file that holds a Linked billing customer's OAuth access token, in the Claude Platform OAuth beta. Its JSON has three fields: `type` with the value `oauth_token`, `access_token`, and `expires_at`, the token's expiry in Unix seconds. Write only a token that has more than 30 seconds left before its `expires_at`. In Python the content is built as:

```python
body = {"type": "oauth_token", "access_token": token, "expires_at": expires_at}
```